Anyone who reviews a sales pipeline weekly in Claude Cowork benefits when stage criteria, instructions and memory stay attached from one review to the next. The way to get that is to take the folder that already holds the pipeline export, prior review doc and stage definitions, and create a Cowork project from it.